**Questions and Answers: The Pressures Behind Mid-Ohio Food Collective's Work with Claude**

*Why is less surplus food reaching food banks?*
In Anthropic's case study, Chief Innovation Officer Nick Davis attributed it to grocers improving at supply chain management and demand forecasting, which captures some supply before it gets to a food bank.

*What else changed in the service area?*
Across central and eastern Ohio, SNAP changed and federal and state funding was disrupted. Meanwhile the number of people asking for help came close to double the level seen before the pandemic.

*How does the organization state its goal?*
Davis put it as "Right food, right time, right place, right service." He explained that the right individual item has to reach the right person exactly when needed, so the person can be stabilized as fast as possible.

*Why does a food bank deal with housing, health and benefits?*
A lost shift, a medical bill or a rent increase usually lies behind a pantry visit, and food alone does not fix those causes. The Food Collective links households to such support and aims to cut the time they rely on charitable food assistance.

*What role does FreshTrak play?*
Director of Software Engineering Mark Mollenkopf built this platform, first released in an early iteration 17 years before the case study. It records each visit, giving neighbors a consistent welcome and sparing them from repeating details. He said that of almost ten years of ideas, "We could only ever go after a fraction of them, because there was time, there was money, there was knowledge."

*How does leadership follow outside developments?*
The organization built a recurring research environment on the Claude Developer Platform. It keeps leaders up to date on trends in four areas: agricultural, economic, regulatory and environmental.